Forcing a tool call doesn't work on Claude Opus 5.6. Messages API code that did so on Claude Sonnet 5 or on Claude Opus 4.1, 4.5, 4.6, 4.7, 4.8, or 5 should use `auto` instead. Older Opus code has more to strip out. An application on Claude Opus 4.6 also drops its sampling parameters, while one on Claude Opus 4.5 or 4.1 drops both its sampling parameters and its prefill, meaning prefilled assistant turns.